A listening address, a tunnel domain, a certificate with its key, and a destination for traffic are everything the proxy is told in the MCP tunnels quickstart (Claude Platform, research preview). The address `":8080"` goes in `listen_addr`. The domain copied from the Claude Console into `TUNNEL_DOMAIN` goes in `tunnel_domain`. The paths `/data/tls.crt` and `/data/tls.key` go under `tls` as `cert_file` and `key_file`. The mapping `echo: http://hello-mcp:9000` goes under `routes`. These four top-level keys make up `config/mcp-proxy.yaml`.